When a lawyer setting up Anthropic's litigation-legal plugin answers "I don't have that yet," Claude's instructions are to note the answer and move on without pushing back. The gap stays visible in the practice profile, the configuration file being written, because an honest `[PLACEHOLDER]` marker is considered better than an invented threshold. Pretending gaps are absent and fighting the user are both ruled out by the `cold-start-interview` skill in the claude-for-legal GitHub repository.